**Q: I've been poking at the Claude Tag channels data source, and `sources.enabled.slack_channel` has a `slack_channel_id` in it. That's going to be Slack's `C…` ID, isn't it?**

A: It is not. In the Anthropic Terraform provider's `anthropic_beta_claude_tag_slack_channels` data source, `sources` tells you which settings level a value comes from. The `slack_channel` source under `items.sources.enabled` or `items.sources.environment_id` carries `slack_channel_id`, and that string is the channel's identifier starting with `slch_`, the same prefix as the item's `id`. Slack's own identifier, starting with `C` or `G`, is at `items.slack.channel_id`. The names are easy to confuse because the data source's optional `slack_channel_id` argument does take Slack's identifier.